A new hire at an aquarium supply store, which runs its product advisor on Claude Platform on AWS, is asked to fetch the records of Anthropic staff views. He files a ticket asking which AWS permissions to request.

The records are Access Transparency events on the Compliance API Activity Feed, and two IAM permissions are involved. `UpdateComplianceSettings` allows switching the **Compliance API** toggle, and `ListComplianceActivities` allows reading the feed. The `AnthropicFullAccess` policy includes both, so an identity that has it needs nothing more for these two steps.

With the permissions granted, he signs in to the Claude Console from the AWS Console with the Admin role. He opens the Compliance page at https://platform.claude.com/data-controls/compliance, turns on the **Compliance API** toggle, and then reads the feed for `anthropic_access` activities.